A cost estimate for a bulk job should not assume that every request sharing a long system prompt will read it from cache. Requests in a batch run asynchronously, with no fixed sequence and possibly several at once, so some of them may miss. Caching is still permitted, and its discount can stack with the batch discount. Best-effort is the term for how prompt caching delivers hits in the Message Batches API.